**One edited conversation, different outcomes across models and clouds**

Send the same edited history, thinking blocks included, to several deployments and the results can differ. Claude Mythos 5.1 on Vertex, Foundry or the Claude API rejects it on any account. Claude Mythos 5.1 on another platform such as Bedrock, along with Claude Fable 5.1 and Claude Opus 5.5, may or may not reject it by default. For that second group, the "bound to a different conversation" 400 becomes certain only once the request sets `prefix_mismatch_behavior` to `"error"`, a field under `thinking.block_binding` that requires beta `thinking-binding-controls-2026-08-01`.